Beta is the release status of skills in Claude Managed Agents on every platform that supports them. That list covers Claude Models on Google Cloud (Anthropic managed), Claude Platform on AWS, Amazon Bedrock, and the Claude API. Skills give agents reusable, filesystem-based expertise for domain-specific workflows, and the header string tied to this beta is `managed-agents-2026-04-01`.